**Does the Migration to AWS plugin ask me questions along the way? My understanding is that it's interactive and not a one-shot report.**

Your understanding is right. The Migration to AWS plugin, listed in the Claude plugin marketplace on claude.com, guides you through each phase of its workflow interactively. It asks clarifying questions on three subjects: scope, compliance and budget. Those questions come first, before the plugin produces its architecture mappings and cost estimates. Expect to answer them during the conversation, and to see the mappings to AWS services and the projected costs afterward.